**Got my agent ID and environment ID. What's the curl to actually kick off a Managed Agents session?**

Post both IDs to `/v1/sessions`. In Claude Managed Agents, which uses the `managed-agents-2026-04-01` beta header, the request looks like this:

```bash
curl -X POST https://api.anthropic.com/v1/sessions \
  -H "Content-Type: application/json" \
  -H "x-api-key: $ANTHROPIC_API_KEY" \
  -H "anthropic-version: 2026-10-21" \
  -H "anthropic-beta: managed-agents-2026-04-01" \
  -d '{
    "agent": { "type": "agent", "id": "agent_abc123", "version": 1 },
    "environment_id": "env_abc123",
    "async_tools": { "type": "enabled" }
  }'
# -> { "id": "sesn_abc123", ... }
```

Replace `agent_abc123` and `env_abc123` with your own values. The body names the existing agent and its version, identifies the environment, and sets `async_tools` to `{"type": "enabled"}`. The response includes the session's `id`, for example `sesn_abc123`, which is also the last path segment of the session's trace URL on platform.claude.com.